**Two keys in one request from TypeScript, how did that happen?**

*Our logs show the shared client's key alongside the one I set for a single job. I thought request headers won.*

They did for this case before v1. In `@anthropic-ai/sdk` v1, which uses Claude API version `2026-10-21`, the client's API key travels as `Authorization: Bearer <key>`. Your `headers: { "X-Api-Key": otherKey }` in the request's options therefore doesn't replace the client's key any longer, and both keys go out.

To use another key for one request, set `Authorization` in that request's `headers` to `Bearer ` followed by the other key:

```typescript
headers: { Authorization: `Bearer ${otherKey}` }
```